On his second day, a new paralegal hears that the firm has its own contract summary tool for Claude Cowork. He assumes there must be a shared drive or an internal link somewhere and starts asking around for it.

The place to look is his Directory in Claude Cowork. The tool is a plugin, a bundle of skills, and the firm published it through its private marketplace, the catalog of company-approved plugins that an admin manages. A plugin distributed this way shows up in teammates' Directory labeled as coming from their company, alongside the public Anthropic plugins. The label lets him tell the firm's plugin apart from the public ones. Whether he needs to install it depends on how it was published: Available to install leaves that to him, while Installed by default or Required means he already has it.